The cloud identity of Claude Code's self-hosted Agent Proxy, its own AWS or Google Cloud identity used from a secrets file entry, has limits on roles and secrets that you apply before adding the entry. Don't grant it Owner, Editor, or administrator-level roles or policies, and don't give it rights to manage IAM. Allow it to read the secrets that the proxy reads and no others. Leave secret stores and other risky hosts out of the entry, because by default sessions can use the identity's permissions on every host listed there.